Someone who wants to give Claude a related set of skills, MCP connectors, commands and agents in one step, instead of adding each piece separately, installs a plugin. The install happens once, in claude.ai or the Claude desktop app. Because Claude stores the plugin on the person's account, Cowork and Claude Code get it too, and there is nothing to reinstall in those products.